**Parsing the list of spend limit increase requests**

Code that reads the output of the Claude API's List Spend Limit Increase Requests endpoint handles two things: an array holding the requests, and a pagination value that may be a string or may be null. The array's elements have the type `SpendLimitIncreaseRequest`. A parser for `GET /v1/organizations/spend_limit_increase_requests` finds the array under the key `data` and the nullable string under the key `next_page`.